**Do I need a tool-execution loop around the summary request?**

*My order assistant has tools for refunds and cancellations. Every normal call goes through a handler that runs whatever Claude asks for. Must the compaction call go through it as well?*

There will be nothing for the handler to run. During on-demand compaction, in beta on the Claude API with the `compact-2026-09-04` header, the summarization call reads the tool definitions in the request but never runs a tool. The response holds only the `compaction` block with the summary.

Keep the refund and cancellation tools in the request, since they should match the rest of the conversation. Two tool-related rules apply before sending. If the last `assistant` turn ends in a tool call, send that turn's tool results first, or the API rejects the request. A `tool_choice` of type `any` or `tool` is rejected too.